Two pieces of information follow your text when a result from the Claude API's browser use tool (`browser_toolset_20260801`) pairs text with a `browser_state` tab report. One line, `Executed on tab_id:`, says where the call ran, using the `tab_id` input if present and the active tab otherwise. A list under `Available tabs:` gives each tab's ID, title and URL, without the `(current)` marker that `list_tabs` output uses. The API composes all of this after a blank line, so your executor should not write it. This appended text is the `Tab Context` footer.